**Code Review spend limits per repository**

Per-repository spend limits in Code Review are optional monthly limits found in the Code Review admin settings. They were added in Claude Code 2.1.354, released December 21, 2026. There are two ways to use them: set a default for each repository, or set a limit for just one. The purpose is to keep a busy repository from using up your budget.